An owner with no business tools linked to Claude can still get a weekly growth briefing from Anthropic's Small Business plugin by supplying CSV exports and pasted reviews, since the competitor scan works from the web and needs no connector. A single connection to PayPal, Shopify, or HubSpot is enough for a connected run. Apollo, Clay, Mailchimp, Square, Stripe, and TikTok Ads are optional, each contributing a further layer. These are the connector rules of the `marketing-monday` skill.